**Q: I'm working through the Claude Cookbook RAG guide and I've finished basic retrieval and summary indexing. What does Level 3 add?**

Level 3 of the Claude Cookbook guide "Retrieval augmented generation" (published July 2, 2024) adds reranking. Retrieval augmented generation (RAG) means fetching documents from your own knowledge base and giving them to Claude as context for its answer. In Level 3, the documents that vector search returns no longer go straight into the answer prompt. Claude first reassesses and reorders them, in a Python function named `rerank_results` that calls `claude-haiku-5-5`. The purpose is to make the final context more relevant, by drawing on Claude's understanding of the context and nuances of both the query and the retrieved documents.